An e-bike rental assistant ran fine on Claude Opus 4.8, receiving notes like "the riverside dock is full" in the middle of conversations. After the team moved the agent to Claude Sonnet 5, each note came back with a `model_does_not_support_mid_conversation_system` validation error.

Those notes are `system.message` events, which append system-level context to a running Claude Managed Agents session. The event is model-gated, and it is rejected with that error when the agent's primary model is unsupported. Within the Opus, Sonnet and Haiku lines, support covers:

- Claude Opus 4.8 and later
- Claude Sonnet 5.5 and later
- Claude Haiku 5.5

Claude Sonnet 5 is not supported, which explains the failures. The payload is not the cause. To keep the dock updates, the team can return to Claude Opus 4.8 or choose Claude Sonnet 5.5 or Claude Haiku 5.5 as the primary model.